**Worked example: planning, storyboarding and checking a carousel**

Suppose a small bakery wants to publish unpaid posts on social media over the coming month, including one carousel, a post made of several cards. The owner uses Social Posts Skills - Automations.app, a Claude marketplace plugin of 15 platform-neutral Agent Skills for organic social posts. Three of those skills match three parts of the job. The order below is one sensible choice for this example.

**Planning the month.** The owner starts with `social-content-calendar`. Its listing says it develops a realistic organic social editorial calendar and an approval workflow, and that it bases them on themes, production capacity and known goals. The owner accordingly states the themes (seasonal breads, staff profiles), how many posts the team can produce, and what the posts should achieve.

**Building the carousel.** One calendar slot holds a concept, "how a sourdough loaf is made." The skill `social-carousel-storyboard` takes a coherent concept such as this one and turns it into an accessible multi-card organic carousel. Its described output has four parts: a narrative, slide copy, layout notes and a handoff.

**Checking the result.** Before approval, the owner passes the copy, visual brief and captions to `social-accessibility-review`. Those three kinds of material are the ones this skill is described as reviewing. It looks at whether the content is clear, inclusive and understandable, and it provides actionable corrections, which the owner can apply to the slides.